A company selling a horoscope-newsletter generator is drafting its sales page. The founder wants to write that output behavior "will never vary," reasoning that the product calls one fixed model, `claude-opus-4-7`, on the Claude API.

That sentence claims more than a pinned model ID provides. The weights of Claude Opus 4.7 are fixed for that ID. The serving infrastructure, meaning the systems that surround the model, can change over time. It includes components such as the request router, safety classifiers and sampling logic. Occasionally an update to these produces minor differences in observable behavior, even though the ID and the weights are the same as before.

An accurate sales line would say that the generator runs on a fixed model version. It should not promise perfectly identical behavior from one month to the next.